A work ID alone is not enough to cut short a work item (a unit of work that a worker takes from the queue) in a self-hosted Claude Managed Agents (beta) environment. The request also names the environment, which is why the REST path holds both values:

```
POST /v1/environments/{id}/work/{work_id}/stop
```

SDK users reach the same operation through `client.beta.environments.work.stop(work_id, environment_id=)`, and either form returns `work.state`. The credential is an API key sent as `x-api-key`. Send the request from somewhere other than the worker host, because agent tool calls are exposed to any API key set there.